Yuki notices that one of her hooks in Claude Code has stopped firing. The notice names a mod that got in ahead of it:

```
hook was skipped. "<mod>" runs first and sent the event on past it.
```

The quoted mod runs before her hook and passed the event onward, so her hook was skipped. What Yuki does next depends on whether she put that mod in front herself.

She opens her user settings and looks at `prependPlugins`. If the mod named in the message is one that she listed there, the fix is hers to make: she changes that mod. If she did not list it in `prependPlugins` in her user settings, the next step is to ask her administrator.

Yuki finds the mod in her own `prependPlugins` list, left over from an experiment, so she edits the mod.